**Changing masked fields step by step in a co-browsed loan form**

A multi-step form can hide different fields from the support agent on each step. In a sample loan application, steps 1 (basic info) and 4 (loan details) mask nothing and use the selector `".none"`, step 2 masks ID fields with `".ssn, .dob"`, and step 3 masks financial fields with `".account, .routing"`. Switching these rules on the fly comes with a caveat: the current version of the Zoom Cobrowse SDK must be re-initialized. The partner-built Zoom plugin in Anthropic's knowledge-work-plugins GitHub repository presents this, in its Form Completion Assistant use case, as contextual masking.